Someone who wants Claude to look through notification logs on the Vybit notification platform, check API usage, or handle access permissions can use the same integration that triggers the notifications. Browsing public vybits, which are Vybit's notification endpoints, and subscribing to them are also included. All four functions are listed for Vybit Notifications, a plugin in the Claude marketplace.